**Next Token Prediction**

Next Token Prediction is the term that Claude Academy's AI Capabilities and Limitations course uses for the core mechanism of generative AI. It means that a model writes its answer word by word, based on what tends to follow what. A reply from a generative AI model is therefore produced one piece at a time from patterns, and the course treats this process as the explanation for how such a model generates anything at all.